Retiring a tunnel for good splits the work between claude.ai and the command line. In claude.ai, an Owner or Primary Owner removes the connectors first and archives the tunnel third. On each install of the tunnel stack, you stop the stack second and delete the stored credentials fourth, pointing the commands at the cluster context, name, and directory belonging to that install. No step starts until the previous one is complete. These four steps make up the removal procedure for an MCP tunnel in Claude Enterprise.